**An email that looks like it's from Anthropic lists an IAM role ARN to put in our KMS key policy. It saves me looking it up, so is it OK to copy from there?**

No. When you set up a customer-managed encryption key (CMEK) for Claude in AWS KMS, never take the role ARN from an email or a chat message. Use only the one that Anthropic publishes on its page for setting up CMEK with AWS KMS:

```text
arn:aws:iam::915198916910:role/anthropic-cmek-client-us
```

The key policy gives this principal `kms:Encrypt`, `kms:Decrypt` and `kms:DescribeKey` on your key, so the value decides who gets that access. It appears in two statements, `AllowAnthropicCMEKCrypto` and `AllowAnthropicCMEKDescribe`, and both should match the published ARN exactly.